**Four misconceptions about task budgets on the Claude API**

Task budgets (beta, Messages API) give a supported model such as Claude Sonnet 5.6 or Claude Opus 5.6 a token allowance for a whole agentic loop through `output_config.task_budget`. Several plausible assumptions about them are wrong.

**"The budget is a guarantee."** It is advisory. A supported model might occasionally spend more than its budget when it is midway through an action and breaking off would be more disruptive than completing it. Enforcement belongs to `max_tokens`, which cuts the response off and reports `stop_reason: "max_tokens"`.

**"A budget makes the effort parameter redundant."** The two settings answer different questions. Effort determines how thoroughly Claude reasons at each step, and the budget determines how much work it does over all the steps together. Because one tunes depth and the other breadth, they are complementary and can appear in the same `output_config`.

**"Thinking doesn't count."** Thinking tokens are part of the count, along with tool calls, tool results and output. Adaptive thinking, in which Claude determines when and how much to think, therefore scales down on these models as the budget is used up.

**"The client has to count the budget down."** The server injects a countdown marker on each request, and that marker does not match across requests for prompt caching. A client that also lowers `task_budget.remaining` on each follow-up request invalidates every cache prefix containing the value. To keep caching intact, pick the budget on the first request, avoid mutating it, and let the model follow the server-side countdown. The optional `remaining` field exists for clients that compact or rewrite their own history, and it is updated only when that replacement happens.